A home-brewing companion chats casually about hop varieties, then a user asks it to rework a whole recipe's water chemistry. The developer wants Claude to work harder from that turn onward within the same conversation. Per-message effort, in beta on Amazon Bedrock's `bedrock-runtime` endpoint, changes effort mid-conversation.

In an InvokeModel request, add a `role: "system"` message to `messages` and set `output_config.effort` on it. The request needs two more things: the `mid-conversation-output-config-2026-07-01` beta, and a model that supports per-message effort on `bedrock-runtime`.

Lacking either one, the request can fail with a 400 error reading `messages.N.output_config: Extra inputs are not permitted`. `N` is the system message's index in `messages`, so a system message at index 4 would show up as `messages.4.output_config`. Seeing it means checking both the beta and the model.